Bettina manages tooling costs for a design agency on Claude Enterprise. One designer's cap is higher than she remembers, and she wants to learn what raised it and how long the higher figure lasts.

List Effective Spend Limits (`GET /v1/organizations/spend_limits/effective`), a beta Claude API endpoint not supported for Claude Console organizations, answers through each row's `auto_raise`. The field is `null` unless the row's `source` is the member's own per-user limit (type `user`) and that limit has an automatic raise. Otherwise it holds three fields:

- `expires_at`: an RFC 3339 datetime such as `"2019-12-27T18:11:19.117Z"`, the start of the limit's next period.
- `reverts_to`: what the revert does.
- `spend_limit_increase_request_id`: the tagged ID (`slir_...`) of the increase request whose automatic approval set the limit.

The limit keeps the raised amount until Anthropic reverts it some time later, so Bettina may see an `expires_at` in the past.